Definely is a plugin listed in the plugins area of the Claude marketplace, at claude.com/marketplace/plugins/definely. Its listing carries the one-line description "Structured contract review tools for legal teams". The page includes an "Add to Claude" link, so the plugin can be added to Claude from the listing itself. Below the description, the page names the individual tools that Definely's MCP server provides.